**400 after compacting, with a task budget set**

*We send `output_config.task_budget.remaining` on our agent's requests. I figured I only had to omit it from the compaction call, but the normal turns afterward return a 400 too. What gives?*

The restriction reaches further than the one call. With the Claude API's on-demand compaction beta (`compact-2026-09-04`), `output_config.task_budget.remaining` produces a 400 on the compaction request, and also on any request that carries the `compaction` block, the signed summary returned by that request.

Since the block is kept first in the history on every request after you adopt it, all of those later turns must go out without the field. Have your request builder omit `output_config.task_budget.remaining` whenever the request has the `compaction` field or its `messages` include the block.